Budgeting prompt cache breakpoints on a Claude message thread starts with the create request. Suppose it marks two breakpoints in `system`, one in `tools`, and sets caching at the top level. On message threads (Messages API beta, header `message-threads-2026-08-12`), those `system` and `tools` breakpoints are counted again on every continue request, and the top-level one counts too. That already makes 4, which is the limit for any request with `thread`. Adding one more `cache_control` to a message block makes five, and the API answers with a 400 `thread_unsupported_request`.